**What is spArxx.io in the Claude marketplace?**

spArxx.io is a connector listed in the Claude marketplace at claude.com/marketplace/plugins/sparxx-io, under the title "Zero-Knowledge Blockchain Timestamping." It lets a person timestamp creative work on the blockchain through Claude or any other AI agent that supports MCP, the open standard Claude uses for secure, authenticated tool access. The listing states its purpose in one line: "Prove you made it first." The term zero-knowledge refers to spArxx.io's claim that only a file's cryptographic fingerprint ever reaches the service, while the file itself is never uploaded.